**How do I test whether the document filter is hiding a file from Claude?**

Claude's Microsoft 365 connector adds `isDocument=true` to every SharePoint and OneDrive file search. Sign in to Graph Explorer as a user who can open the missing file, consenting to `Files.Read.All` if asked. Run this, replacing `budget` with a word from the file that few other files contain:

```
POST https://graph.microsoft.com/v1.0/search/query
{"requests":[{"entityTypes":["driveItem"],"query":{"queryString":"(budget)"},"size":100,"sortProperties":[{"name":"LastModifiedTime","isDescending":true}]}]}
```

Repeat it with the filter and the same word:

```
POST https://graph.microsoft.com/v1.0/search/query
{"requests":[{"entityTypes":["driveItem"],"query":{"queryString":"(budget) AND isDocument=true"},"size":100,"sortProperties":[{"name":"LastModifiedTime","isDescending":true}]}]}
```

If a Word, Excel, PowerPoint or PDF file you expected appears only in the first search, your search index isn't marking it as a document. Open a case with Microsoft Support and share both searches. If the file appears in neither, the filter isn't the cause.